**Managed-token mint events**

A managed-token mint event is the provisioning of a managed credential for a user's use of a connector. In the Claude API's Get Connector Usage endpoint (`GET /v1/organizations/analytics/connectors`; Claude Enterprise plan, `read:analytics` scope), such an event carries user attribution but no surface attribution. It counts as observed auth activity for the managed-auth fields on `user_id` and `rbac_group_id` cuts, attributed to the user the credential was provisioned for. It never counts on a cut that references `product`, whether through `group_by[]` or `filter[]`.